**SAP MDK MCP Server in the Claude marketplace: four tools total, all prefixed `mdk-`. Correct?**

Correct on both counts. The plugin's marketplace listing shows exactly four tools, and each name starts with `mdk-`, matching the abbreviation for SAP's Mobile Development Kit. In the order listed, they are `mdk-create`, `mdk-gen`, `mdk-manage` and `mdk-docs`. These four make up the tool list for a plugin whose stated job is AI-assisted development of SAP MDK applications, which the listing spells out as creating, validating, migrating and deploying cross-platform mobile apps.